**How many tokens did five support tickets take with compaction?**

Five support tickets took 86,446 tokens in total, made up of 82,171 input tokens and 4,275 output tokens, across 26 turns. Twice during those turns the history was summarized and cleared. These numbers came from a demo in the Claude Cookbook's "Automatic context compaction" tutorial of November 24, 2025, and they describe that one run. The feature behind them was SDK-based compaction, switched on in the Anthropic Python SDK through the `compaction_control` parameter. It suits older models or summarizing with a cheaper model, while server-side compaction was the recommendation for Opus 4.6.